**Watching environments with Claude API webhooks**

Creation, update, archiving and deletion are the four environment changes that have event types in the Claude API beta webhooks. The environment that triggered the event is named by its ID in the `environment_id` field of the payload's `data`. A handler recognizes these events by the `data.type` values `environment.created`, `environment.updated`, `environment.archived` and `environment.deleted`.